An agent that summarizes product reviews posts the results to a retailer's catalog API. Its request payloads are assembled from text that strangers wrote, and the developer does not want the API key inserted anywhere near that text.

On Claude Managed Agents (beta), a vault's environment variable credential shows sandbox code a placeholder, and the real secret is swapped into outgoing HTTPS requests. The credential's `injection_location` setting decides which parts of the request get the swap. The recommended value is:

```json
{"header": true, "body": false}
```

Bodies are often built from content the agent reads, so a key placed there is more exposed than one in a header.

Before applying this value, the developer should confirm that the catalog API reads its key from a header. A service that looks for the key in the body would get the placeholder and reject the request.